**No stopping partway, and no `/skill-test`**

Two rules apply to Claude once it begins running and evaluating the test cases for a skill. It should continue through the whole sequence, because the work is meant as a single continuous run of steps and should not be halted in the middle. It should also leave other testing skills alone, and `/skill-test` is named explicitly as one not to use. Both rules are set by skill-creator, the skill for creating, improving and measuring skills in Anthropic's anthropics/claude-plugins-official repository.